# Code review: bumping the Anthropic C# SDK from 12.47.0 to 13.1.0

The pull request upgrades an internal admin and chat service with one changed line:

```diff
- <PackageReference Include="Anthropic" Version="12.47.0" />
+ <PackageReference Include="Anthropic" Version="13.1.0" />
```

**Comment 1: this crosses a breaking change.** The upgrade passes through 13.0.0 (2026-10-21), which added support for API version 2026-10-21 and flagged that as breaking. Please say so in the description and run the full test suite, since this is more than a routine bump.

**Comment 2: search for two streaming methods.** If the service calls `Aggregate()` or `CollectAsync`, their return point moved. Version 12.56.0 (2026-10-14) made them return at the end of the response body, where they previously returned at the `message_stop` event.

**Comment 3: two fields were deprecated in this range.** Rate limits got `group` with `display_name` in 12.49.0 (2026-09-18), and `group_type` was deprecated. RBAC (role-based access control) roles got `display_name` in 12.54.0 (2026-10-07), and `name` was deprecated. Move any code that reads the old fields to the new ones.

**Comment 4: 13.1.0 is the right target for user profile enforcement.** User Profiles became generally available in 12.59.0 (2026-10-20). Version 12.60.0, released the same day, added organization webhook endpoints and user profile enforcement events. Enforcement status, actions and the filter on user profiles came only in 13.1.0 (2026-10-21), so stopping at 13.0.0 would leave those out.

**Verdict:** changes requested on comments 1 to 3.